A slow custom tool may still be working after its first result block has gone back to Claude. Its subsequent `tool_result` blocks are sent in later messages. Only the initial block for each call has to sit alongside the others in the one user message that answers Claude's parallel `tool_use` blocks. This arrangement applies on the Claude API when a developer uses the optional feature called async tools.